**Estimating work for our sprint. How much new token-validation code does the MCP server need before agents from Claude Managed Agents can call it?**

No special token handling is required there. The MCP server validates the access token as it would any other.

With workload authorization grants (beta, available by request), the new logic sits in your OAuth authorization server. Anthropic sends a grant, a short-lived JWT identifying the agent and its organization, to your token endpoint. The authorization server verifies it and returns a bearer token whose audience is restricted to the `resource` value.

The MCP server does have prerequisites: it must implement MCP authorization, use the streamable HTTP transport, and have a public `https` URL on the default port.